**Pasted the ID of our staging tunnel into `tunnel.id` by accident. I've edited it. Why does a colleague say I need to delete the stored *domain* too?**

Your colleague is right if the setup component issues the server certificate for your Claude Enterprise MCP tunnel. Setup stores the tunnel domain and ID at its first run, and with a setup-issued certificate the correction is to remove the stored domain and run setup again, even when the ID is the only wrong value. Editing `tunnel.id` (Helm) or `TUNNEL_ID` (Docker Compose) is not the whole fix.

That run needs a valid setup token only if you obtained one for the correct tunnel. One Docker Compose exception exists: when only an added host has the wrong value, you skip both the removal and the setup run.